**Modified wrapper methods in the Unreal Join/Start Pattern**

The Unreal Join/Start Pattern in the partner-built Zoom plugin (anthropics/knowledge-work-plugins, Meeting SDK skill) includes a guardrail about methods that the Unreal wrapper has modified. The wrapper is the layer Unreal code uses to call the Zoom Meeting SDK. Its instruction is: "For modified wrapper methods, verify input/output differences from native docs." The check applies to modified methods, and it covers both what a method takes in and what it gives back.